**NAT gateway or VPC endpoints for a Claude apps gateway ECS task**

A NAT gateway gives a Claude apps gateway task in private subnets the egress it needs in order to start on Amazon ECS. Without a NAT gateway, provide these instead:

- interface endpoints for Secrets Manager, ECR, and CloudWatch Logs
- an S3 gateway endpoint

CloudWatch Logs is on the list because the `awslogs` log driver needs it at the same stage of startup. If the subnets have no path to Secrets Manager or ECR, the task stops with `ResourceInitializationError` before the gateway logs anything.